A corporate development manager is weighing the purchase of a rival, to be paid entirely in her company's shares. Her chief financial officer asks whether the deal would raise or lower earnings per share. The standard test for that question is accretion/dilution analysis: a deal is accretive if the figure goes up and dilutive if it goes down.

Merger Model, a use of the Investment Banking plugin for Claude, runs accretion/dilution analysis on acquisitions. The plugin's Claude marketplace listing gives this example prompt: "Run an accretion/dilution analysis for a $5B all-stock acquisition". That prompt names the analysis, the size of the deal ($5B) and the form of payment (all stock). She can follow the same pattern after adding the Investment Banking plugin, replacing $5B with the price of her own proposed acquisition.